A cinema chain wants to know if a new prompt improved its Claude-written showtime answers. While planning the test, the developer notices five other Claude features in the app (refund replies, film blurbs, snack upsells, seat help and review digests) and sketches one harness with a single overall score.

That sketch is the "grand unified eval," which the `/claude-api build-eval` workflow lists as a failure mode. An eval is a set of inputs, a way to run the app on them, and a way to grade the outputs, and the scoping rule is "one flow, one eval." Six flows mean six separate evals.

Only the flow that was asked about gets built. The developer creates the showtime eval, with its own inputs and grader, and stops there without building the other five.